**Something seems off with whatever runs my Claude Code background sessions. How do I inspect it?**

That process is the supervisor, which hosts background sessions for agent view (research preview). Two shell commands show what it is doing:

```bash
claude daemon status
claude daemon logs
```

`claude daemon status` prints the supervisor's state, version, socket directory, and worker count. `claude daemon logs` follows its log file, `~/.claude/daemon.log`, printing new lines as they arrive until you press `Ctrl+C`. For a single session's recent output, as opposed to the supervisor's log, run `claude logs <id>` with that session's short ID.